**`ClaudeAgentOptions` (Claude Agent SDK, Python)**

`ClaudeAgentOptions` carries the model, tools and system prompt, and it is the Claude Agent SDK's equivalent of `Agent(...)` in the OpenAI Agents SDK.

| `Agent(...)` field | `ClaudeAgentOptions` equivalent |
|---|---|
| `instructions=...` | `system_prompt=...` |
| `tools=[fn]` | `mcp_servers={...}` plus `allowed_tools=[...]` |
| `model=...` | `model=...` |

One field is renamed, one splits into two, and one keeps its name.